**Sessions in the Code tab**

A session in the Claude desktop app's Code tab is a conversation with Claude about your code. You start one by typing what you want Claude Code to do in ordinary language, for example:

- `Find a TODO comment and fix it`
- `Add tests for the main function`
- `Create a CLAUDE.md with instructions for this codebase`

For a first try, a small project that you know well shows what Claude Code can do faster than anything else.